Having Zoom Video SDK cloud recordings written straight into your own S3 bucket is the task of the guide "Video SDK Bring Your Own Storage". Automated retrieval and storage of recordings belongs to "Recording Download Pipeline", capture of raw streams for custom recording and processing belongs to "Raw Recording", and post-meeting recordings and transcript workflows belong to "Recording & Transcription". The four guides are entries in the use-case index of `zoom-general`, a reference skill in the Zoom plugin for Claude kept in anthropics/knowledge-work-plugins.